**Why a new Claude Code session can start at an old effort level**

A fresh Claude Code session may open at a level you picked during a previous one. That happens because any effort level from low through xhigh carries over after being set with the `/effort` slash command. In a side-by-side test of effort levels, this carryover could leave a run at the wrong level. Two controls prevent it. For a named level that lasts one run, pass the flag at launch, as in `claude --effort low`. For the model's default, reset inside the session with `/effort auto`.